After updating Anthropic's command-line tool on his laptop, Dmitri ran a command to list some resources and got an interactive view in his terminal, which he had not seen on the older build. He wondered whether he had switched on a setting by accident.

Nothing was misconfigured. Version 1.3.0 of the `ant` CLI, released on 2026-04-23, made the interactive explore format the default output for retrieve and list commands. The default has a condition: it applies when the CLI is connected to a TTY, meaning an interactive terminal such as the window in which Dmitri types. The change named only retrieve and list commands and only the TTY case. With `ant` CLI 1.3.0 or later, Dmitri needs no flag to get the explore format when he runs one of those commands at his terminal.